**Does Anthropic's Code with Claude site have a session on how the people who build Claude Code actually use it day to day? I keep hovering over the agent and would like to see their habits.**

It lists one that fits. The session is described as a walkthrough of the workflows Claude Code engineers use to get the most out of the agent, meaning Claude Code itself. Its pitch speaks to your situation: "Stop babysitting your AI and start orchestrating it." The listing sets constant supervision of the AI against orchestrating it, and it presents the engineers' own workflows as the material to be walked through.